Checking how ads are performing, changing a budget, stopping a campaign for a while, and starting it again are routine tasks for an advertiser. All four can be handled in conversation with Claude through a marketplace plugin that works with the user's connected Meta, Google, or TikTok ad account. Its name is AdWhispr Ads.